**Q: Reading Zoom Phone call handling settings: I put the setting type at the end of the GET URL, same as PATCH, right?**

No. According to `call-handling-patterns.md`, a reference file in the phone skill of the partner-built Zoom Plugin for Claude, the `GET` endpoint has no `{settingType}` path segment and ends at `/settings`. Only `POST` and `PATCH` carry that final segment. The file lists the call handling endpoint family as three routes:

```
POST  /phone/extension/{extensionId}/call_handling/settings/{settingType}
PATCH /phone/extension/{extensionId}/call_handling/settings/{settingType}
GET   /phone/extension/{extensionId}/call_handling/settings
```

All three routes include `{extensionId}` in the path, so each request addresses a particular extension.